# Questions and answers: MCP servers in a Claude Code setup

**What job does MCP do among the extensions?**
MCP handles external connections, such as a database or Slack. The other Claude Code extensions cover other problems: always-on context goes in CLAUDE.md, on-demand knowledge and workflows go in skills, isolation comes from subagents, and automation comes from hooks. One setup might use CLAUDE.md for conventions, a skill for deployment, MCP for the database, and a hook that lints after every edit.

**How does Claude learn to use a connected database well?**
Pair the server with a skill. MCP supplies the connection, and the skill documents your schema and query patterns.

**Can an external action fire automatically?**
Yes. A hook, which runs at a lifecycle event, can trigger external actions through MCP. For example, a post-edit hook can send a Slack notification when Claude modifies critical files.

**How much context does a server use?**
The cost is low until a tool is used. Tool names load at session start, and full schemas load on demand. Skills load in a similar two-stage way: descriptions arrive at session start and cost a little on every request, while full content loads when the skill is used.

**Which server applies when several share a name?**
Features can be personal (only you), project (shared with your team through the repository), or organization (from your administrators), and precedence depends on the feature type. For same-named MCP servers, only one applies. A server deployed through managed settings is used over the others. Otherwise the order is:

1. The server you added for yourself in this project
2. The project's shared server
3. The server you added for all your projects